Amara is writing a small internal tool that will configure Claude across her university's Slack channels, and she wants one constant for the address that every call shares.

In the Claude Tag API, which is in beta and available to organizations on a Claude Enterprise plan, each channel and workspace path begins with `https://api.anthropic.com/v1/organizations/claude_tag`. Short paths such as `/slack_channels` and `/slack_workspaces/{id}` are appended to that prefix. She stores it once and reuses it, here to list her workspaces:

```bash
BASE="https://api.anthropic.com/v1/organizations/claude_tag"

curl "$BASE/slack_workspaces" \
  -H "x-api-key: $ANTHROPIC_API_KEY" \
  -H "anthropic-version: 2026-10-21" \
  -H "anthropic-beta: experimental-claude-tag-2026-10-21"
```

The same variable gives her `$BASE/slack_channels` for setting up or listing channels. The API key comes from the organization's primary owner, the only person who can create it, in **Organization settings > API**.